# Review checklist: what fails in ELA output from `k12-lesson-differentiation`

The `k12-lesson-differentiation` skill in anthropics/k12-teacher-skills sets rules for the teacher plan and three tiered worksheets it builds for English language arts. A draft breaks those rules in any of these cases.

**Formative Check**
- The mid-lesson checkpoint says "circulate and observe". It must fall during reading or writing work time and name a trigger or artifact.
- The exit ticket lists Got it, Almost there and Needs re-teaching without saying what a student must produce for each in this lesson. A passing "Got it" might require naming the central idea and citing two pieces of text evidence.

**Worksheet contents**
- `worksheet_group_a`, `worksheet_group_b` or `worksheet_group_c` carries teacher notes, look-fors or rationale.
- Any of the three lacks the vocabulary glossary, sentence frames, "If you finish early" anchor task or open-ended reflective prompt. Rubric O5 asks for these Universal Design for Learning supports on every tier, drawn from `shared` so that they match.

**Scaffolds**
- A per-task scaffold block appears outside the Below tier, or a task has more than one above it.
- The fade of rule R7 is ignored. Task 1 may combine primary and secondary scaffolds only when they are genuinely different modes, Task 2 takes one lighter scaffold, and Task 3 onward takes none, without comment.

**Blocks**
- Task text was re-typed. Each task should be pulled as shown here and followed by a workspace block, which keeps it identical across tiers:

```json
{"type": "from_shared", "key": "tN", "label": "N"}
```

- Answer boxes were added, although writing space is automatic.
- A pipe-character vocabulary table was typed into a `text` field instead of using `from_shared: vocabulary`, which the renderer formats itself.
- A tier-only add-on, such as the Above "Go further" extension, has no headed section of its own.